Growth planning for a multitenant product on Claude's Skills API should include a count of tenants. When each tenant's custom Agent Skills sit in a workspace of their own, every new tenant consumes one more workspace. Contact the account team if the projected count is higher than the organization is allowed. The ceiling to compare against is the default limit of 1,000 workspaces per organization.